**The Windows profile grant in srt: tool directories**

Anthropic Sandbox Runtime's profile grant on Windows (alpha) gives the sandbox group read and execute access, never write, to per-user tool directories. These include `%LOCALAPPDATA%\Programs`, `%LOCALAPPDATA%\Microsoft\WinGet`, `%APPDATA%\npm`, the Node version managers (`%APPDATA%\nvm`, `%APPDATA%\fnm`, `%LOCALAPPDATA%\fnm_multishells`, `%LOCALAPPDATA%\Volta`) and `%LOCALAPPDATA%\pnpm`. Also covered are `%LOCALAPPDATA%\Microsoft\dotnet` and, under `%USERPROFILE%`, `go`, `.dotnet`, `.bun`, `.deno`, `.jdks`, `pipx`, `miniconda3`, `anaconda3`, `.nuget`, `.rustup` and `.cargo`. Cargo's `credentials` and `credentials.toml` stay denied.